**Tunnels API authentication: two options**

The Tunnels API is what a tunnel stack, the MCP tunnel software deployed inside your network, authenticates to, and a deployment picks one of two approaches. Programmatic access, built on Workload Identity Federation, is the recommended one. The manual flow skips it, and you provide the credentials yourself. Choosing the manual flow is fully supported: the Helm deploy guide and the Docker Compose deploy guide each carry a **Without programmatic access** tab. MCP tunnels are in research preview on Claude Platform.